**Q: Do I hand-write the public key files that MCP servers fetch to verify agent tokens from self-hosted Claude Managed Agents?**

No, the `cma-server` binary generates them. Pass it your agent identity issuer URL and signing key through environment variables:

```bash
CMA_AGENT_IDENTITY__ISSUER=https://agents.example.com \
CMA_AGENT_IDENTITY__KEY_FILE=./agent-identity/signing-key.pem \
  ./cma-server export-issuer -out issuer-files
```

The `export-issuer` command writes the public keys to `issuer-files/.well-known/`. Serve the `issuer-files` directory at the root of the issuer's hostname, here `agents.example.com`, with the content type `application/json`. A static web host works.

Be careful about rerunning setup: creating the signing key and exporting again can overwrite your key and publish another, and receiving MCP servers and gateways then refuse your servers' tokens.